A project coordinator keeps seeing a warning about old servers across the top of Claude Desktop. She doesn't manage any servers and simply wants the space back so she can get on with drafting reports.

She can close it herself. The warning is the Claude Desktop notice "Claude may stop connecting to some older servers", an advance warning of a security change; nothing is broken. These steps apply to Claude for Government and Claude Desktop on third-party (3P). If the notice's **Details** window is open, titled **Some servers may need an update** or **An upcoming change for some servers**, she clicks **Done** first. Then she clicks the **X** on the notice at the top of the app. Dismissing it isn't necessarily permanent: the notice can return, for example after an app update, and she can close it the same way again.